The maintainer of an open-source starter kit for garden-planning apps keeps a table describing every Claude capability the kit wires up. The row for letting Claude change planting-schedule files has its data-handling columns empty, and a contributor has guessed that both hold the same value.

That row describes Claude Platform's text editor tool, which lets Claude view and modify text files. Used on the `/v1/messages` endpoint, the Messages API, the tool is eligible for HIPAA readiness, and its HIPAA status reads simply "Eligible".

The zero data retention status is a separate entry with a qualification: the tool is eligible, restrictions apply to Covered Models, and it is a client-side tool run in the developer's environment. The maintainer enters "Eligible" under HIPAA, records the Covered Models restriction under zero data retention, and lists `/v1/messages` with the `text_editor` tool as the applicable endpoint.